One allow or deny decision applies to every tool call in a Claude response when a Claude Enterprise organization has its AI security server review tool use through Inference hooks. That review is the `tool_call` event, and it happens only with **Validate tool calls** on. A second setting is required as well, one that the `prompt` event (the check before inference starts) also needs. It is on by default, and its name is **Check prompts and tool calls**.